**`receive_messages()` and `receive_response()`**

`receive_messages()` and `receive_response()` are the two methods for reading output from a `ClaudeSDKClient` in the Python Agent SDK, and both give an async iterator of `Message` objects. They differ in scope. `receive_messages()` delivers all messages from Claude. `receive_response()` delivers messages until a `ResultMessage` arrives, includes that `ResultMessage`, and then finishes.

```python
async def receive_messages(self) -> AsyncIterator[Message]
async def receive_response(self) -> AsyncIterator[Message]
```